Revoking access to a Claude Design project, whether from a user, a named access group, or an authorized agent, produces an entry in the Claude Compliance API activity feed (`GET /v1/compliance/activities`). The entry points to the project through `design_project_id` and to the member who lost access through `principal_id` and `principal_type`. Its `type` is `design_project_member_removed`, and the object is named `DesignProjectMemberRemoved`.